**Get Claude-generated file metadata (Claude Compliance API)**

"Get Claude-generated file metadata" is an endpoint of the Claude Compliance API, called with the GET method at this path:

```
GET /v1/compliance/apps/chats/generated-files/{claude_gen_file_id}
```

It returns metadata for a file that the assistant created via tool use. The `claude_gen_file_id` segment of the path identifies which generated file to describe, and the response carries details such as the file's display name, MIME type and size in bytes.